Every night, a car wash chain redeploys the Python service behind its soap-and-wax ordering agent, and the developer wonders what the service forgets each time. The agent runs on Claude Managed Agents with async tools (`async_tools={"type": "enabled"}` at session creation), which let it keep working while tool calls are open. Anthropic's Python reference client tracks those calls in four collections:

```python
seen: set[str] = set()      # event IDs already handled
closed: set[str] = set()    # IDs of calls that have a result
asked = {}                  # custom tool calls waiting for the echo of a confirmation
approved: set[str] = set()  # IDs of calls this client allowed
```

All four exist only in memory, and a redeploy empties them. A client that has to survive a restart needs more than this code: it records each call's event ID before starting the call, and its result before sending it, in storage that outlives the process.